`reference/reschedule-scope.md` is the file that the `daily-production-report` skill, in Anthropic's Claude for Manufacturing plugin, tells Claude to read before proposing a reschedule or changeover move. The skill sets a hard scope line on rescheduling: one or two traced moves, never a re-optimised day. The reason it gives is that a plausible-looking schedule that quietly violates constraints is worse than no proposal at all.